**Q: New to Claude Managed Agents. My session finished. How do I go back through what happened, in Python?**

Read the session's event log with the Anthropic Python SDK by iterating over `client.beta.sessions.events.list`. Managed Agents is in beta, so the call takes a `betas` list. The value below is the one used in the Claude Cookbook Outcomes guide published May 3, 2026.

```python
import anthropic

BETAS = ["managed-agents-2026-04-01"]
client = anthropic.Anthropic()

for ev in client.beta.sessions.events.list(session.id, limit=1000, betas=BETAS):
    print(ev.type)
```

Here `session` is the session you created earlier. Each event has a `type`, such as `agent.tool_use` for a tool call the agent made.